A property management app gives its agent two tools that the app itself executes: one schedules a repair visit and the other refunds a tenant's deposit. The developer has begun writing a home-made gate so that a person sees refunds before they happen.

Claude Managed Agents added permission policies for custom tools on December 9, 2026. Two policies address this case:

- `auto` has the server check each call.
- `always_ask` lets you approve each call yourself.

The developer could put `auto` on the scheduling tool and `always_ask` on the refund tool, so that a staff member decides on every refund. One duty stays with the application: it must run only the custom tool calls that are allowed. The code that executes the refund therefore has to confirm that a call was allowed before moving any money.